Requests that should run as you, with the same roles you hold, call for a Claude Developer API key that is tied to you. Such a key can be limited to a single workspace, or it can reach the workspaces in which your role permits API use. The trade-off is that it ends with your membership, whether you leave the organization yourself or get removed. Claude Platform calls this type a personal key.